**Q: I lead a frontend team with our own design system. Can we put that into a Skill for Claude, and what would we gain?**

You can. Skills, which are documents of instructions and domain knowledge that Claude loads on demand, are highly customizable. Anthropic's November 12, 2025 article "Improving frontend design through Skills" lists a company's design system, specific component patterns and industry-specific UI conventions as things a team can bake into its own Skill. According to Anthropic, encoding those decisions turns them into a reusable asset for the entire development team. The Skill becomes organizational knowledge that persists and scales, and it keeps quality consistent across projects.